**Q: My droplet data has a lot of background RNA. What is the fix called, and which tools do it?**

The step is ambient RNA correction, and it removes contamination that comes from lysed cells in single-cell RNA-seq data. The scverse QC guidelines in the single-cell-rna-qc skill of Anthropic's bio-research plugin recommend it in exactly your situation: high background RNA in droplet-based data. They name three tools for it, SoupX, CellBender and DecontX. The skill's own QC workflow does not include ambient RNA correction, so you would run one of those tools separately. The guidelines also list suspected high ambient RNA contamination as a reason to consider more stringent cell filtering.